When an agent owns a remote session, a reviewer may want to know which user sent a given prompt. The Claude Enterprise Compliance API records that sender per message whenever the user message can be attributed to someone. Assistant messages never have a sender recorded, and unattributable user messages have none either; both show `null`. The field to read in the transcript is `sent_by_user_id`.